`google_cloud` is the `platform` value that makes the Anthropic Terraform provider (beta) work with Claude Models on Google Cloud (Anthropic managed). It is set together with `google_cloud_project` and `workspace_id`, here filled from declared variables:

```hcl
provider "anthropic" {
  platform             = "google_cloud"
  google_cloud_project = var.google_cloud_project
  workspace_id         = var.workspace_id
}
```

Google Cloud credentials take the place of Claude API credentials. The provider rejects both `organization_id` and `profile` on this platform, where fewer resources are available.